Marisol coordinates events for a trade association, and most of her day happens on websites. She reads a venue page, clicks through to the room list, goes back, and opens the next one. When she wants AI help, she copies paragraphs into a chat window and then returns to the browser to do the clicking herself.

Claude in Chrome removes that split. It lets Claude work inside the Chrome browser alongside her, reading pages, clicking and navigating from site to site. Marisol can ask Claude to go through the venue pages and collect what each one says about its rooms. She keeps control while it works, because by default Claude in Chrome asks before sensitive actions and she approves or denies each one. On any site that requires a login, she signs in herself first, since Claude can't do that for her.